The gotchas file for Anthropic's cash-flow-snapshot skill, part of the Small Business plugin, calls it a mistake to assume that all PayPal receipts settle in 1–2 business days. Its reason is that PayPal holds funds differently for disputes, new sellers and high-value transactions. According to the file, applying one flat settlement assumption to every receipt produces overconfident inflow timing in the forecast.